**`webhook-id`, `request_id`, `reference_id`: three IDs, one purpose?**

Two values, two purposes. This applies to an Inference hooks AI security server, the HTTPS service that gives allow or deny verdicts for a Claude Enterprise organization.

`webhook-id` and `request_id` are the same value: Anthropic sends it as a header and in the body. It is unique for each delivery and reused on a connection-failure retry, so it is the one to key and deduplicate your verdict records on.

`reference_id` travels the other way. Your server returns it, and Anthropic puts it on the `inference_hooks_request_denied` activity recorded for each denial. Save it beside each verdict so you can link your records to denials in the Activity Feed.